For someone who wants to handle their own RingCentral communications from inside Claude, the Claude marketplace has a plugin listing with the tagline "Calls, SMS, and voicemail". That listing is RingCentral Phone. It appears among the marketplace's plugins at the address claude.com/marketplace/plugins/ringcentral-phone, and its stated scope is a user's personal RingCentral communications.